**Could someone show a minimal working example? I've got an agent ID and an environment ID for Claude Managed Agents, I'm in Python, and I want new work to stop at twenty-five dollars.**

Add `budget` to the session create call in the Python SDK's beta namespace:

```python
session = client.beta.sessions.create(
    agent=AGENT_ID,
    environment_id=ENVIRONMENT_ID,
    budget={
        "type": "limit",
        "max_list_cost": {"amount": "2500", "currency": "USD"},
    },
)
```

Note the amount: `"2500"` is in minor units, cents, so it means $25.00 and not $2,500. It is passed as a string. The ceiling applies to list cost, the session's consumption priced at public list rates. When that total reaches $25.00, the session pauses as `idle` with `stop_reason: budget_reached`. The request that crosses the line still completes, so the final figure can land above $25.00.